**A token can outlive the thread it came from**

Holding only a resumption token is risky when a paused Claude API turn lives on a thread. The token lasts much longer than the thread's server storage, so the blocks that the server stored may have expired by the time you come back. For that reason the application saves the conversation and the complete blocks alongside the token. This split, where the thread stores complete blocks and you keep the token, is how message threads combine with the Resumable Messages beta.